**Setting up Visual Studio for C++ or C# Zoom video apps**

To build against the Zoom Video SDK for Windows, a developer needs an MSVC v142 or v143 compiler and the Windows 10/11 SDK, and may optionally add C++ CMake tools. The `video-sdk/windows` skill in the partner-built Zoom plugin for Claude places these under the Visual Studio workload "Desktop development with C++". Writing the application in C# adds two more components, the .NET Framework 4.8 targeting pack and C++/CLI support, which the skill groups under the workload ".NET desktop development".